**My streaming view redraws the whole reply on every update. With the Anthropic Ruby SDK, do I need my own buffer to track the text so far?**

No buffer is needed, since `Anthropic::Streaming::TextEvent` carries both the new piece and the running total. A `MessageStream` from `client.messages.stream` yields this event whenever the API returns a text `content_block_delta` event. `event.text` holds the delta, meaning only the newly arrived text, and `event.snapshot` holds the text accumulated so far:

```ruby
stream.each do |event|
  case event
  when Anthropic::Streaming::TextEvent
    event.text      # " there"
    event.snapshot  # "Hello, there"
  end
end
```

Use `event.text` when you append to existing output, and `event.snapshot` when you replace what is displayed on each update.